Sections 4 and 5 of the aia-generation skill's default AI impact assessment template cover oversight and accuracy. "Decision-making and oversight" rates the human in the loop as Always, Nominally (rubber-stamp risk) or No. It also records the override mechanism, appeals or correction for affected parties, and a named owner. "Accuracy and bias" gives the error rate as known, estimated or untested, describes the failure mode (whether errors are surfaced, logged, corrected) and says whether bias testing was done. The skill is part of the ai-governance-legal plugin in the anthropics/claude-for-legal repository.